An operations manager, Aisha, never opens a terminal. A developer on her team offers to build a release checklist from his Claude Code session, and she has two questions: can their company use this at all, and will she need to install anything to read the result?

As Anthropic announced on June 18, 2026, Claude Code artifacts were in beta for Team and Enterprise organizations, so the first answer depends on the company's account type. An artifact is a live, interactive web page built from a session's full context. The developer would create it from the Claude Code CLI or the desktop app, the two places where the beta was offered. The second answer is simpler, since the pages open in any browser. Each artifact is private to its author by default, so the checklist starts out visible only to the developer.